A game developer named Yuki keeps Claude Code sessions open on a laptop and on a desktop build machine. She wants a say before Claude on one computer sends a message to her session on the other.

The `isolatePeerMachines` setting does this: it asks the user before Claude messages their sessions on other computers. Claude Code 2.1.361 (January 6, 2027) added a `/config` option for it, so Yuki can find it from inside a session:

```
/config
```

On release day she has the two machines coordinating constantly, and approving every message slows her down. The same version also added a way to stop the `isolatePeerMachines` prompt for the current session. That choice applies to the session she is in, which suits a single busy afternoon of work between the two computers.